# Where tool calls go in plan mode

In the Claude Agent SDK's `plan` permission mode, Claude explores the codebase and produces a plan, which fits code review and the stage before a large change. This passage follows three routes that a call can take during planning.

The first route ends at `canUseTool`, the callback that handles calls needing approval. `AskUserQuestion` calls and most edits with Claude's file tools outside protected paths go there, even when an allow rule matches. A `PreToolUse` hook returning `allow` doesn't keep those edits from the callback either.

The second route skips the callback because the call simply runs. A read-only shell command such as `ls` and a `WebFetch` call to a preapproved documentation domain both run this way, whether classifier review is on or off.

The third route leads to auto mode's classifier, a model that reviews actions before they run. If auto mode is available and no allow rule approves the call, Claude Code can send it shell commands, web fetches, web searches, and calls to MCP tools that their server marks read-only. With review on, the classifier approves or refuses other shell commands (apart from some critical-path removals) and other `WebFetch` calls without your callback. With review off or auto mode unavailable, those calls reach the callback. Web searches and read-only MCP calls that no allow rule approves also reach it while review is off.

Review is on by default. Setting `useAutoModeDuringPlan` to `false`, in the `settings` option of `query()` or in your user settings, turns it off. From February 16, 2027, on Claude Code v2.1.348 or later, it can also be off in sessions such as those on a cloud provider.